**Streaming compared with polling for outcome status**

Two routes tell a client how a Claude Managed Agents outcome is going. An outcome is a target description plus a rubric that a grader evaluates after the agent works, and the feature is in beta under the `managed-agents-2026-04-01` header.

**Listening to the event stream.** The stream suits an interface that displays activity as it happens. It interleaves `agent.*` events, such as messages and tool use, with `span.outcome_evaluation_*` events, which only outcome-oriented sessions produce and which expose the loop count and the grader's feedback process. A `span.outcome_evaluation_ongoing` heartbeat can drive a "grading in progress" indicator and nothing richer, because the grader's internal reasoning is opaque.

The event to wait for is `span.outcome_evaluation_end`. It arrives when the grader completes an iteration or when an interrupt hits a session whose outcome is active. Its fields are `id`, `outcome_evaluation_start_id`, `outcome_id`, `result`, `explanation`, `iteration`, `processed_at` and `usage`, the last of which counts input, output, cache creation and cache read tokens.

**Polling the session.** A client that checks in occasionally can call `GET /v1/sessions/{session_id}` and read `outcome_evaluations[].result`. With the Python SDK, where `client` is an `Anthropic()` instance and `session` already exists:

```python
session = client.beta.sessions.retrieve(session.id)

for outcome in session.outcome_evaluations:
    print(f"{outcome.outcome_id}: {outcome.result}")
```

A poller has to recognize three in-progress values. Before an evaluation completes, `result` reads `pending`, `running` or `evaluating`, and none of these is a verdict on the artifact.

A dashboard that shows tool calls and the grader's written explanation fits the stream. A periodic script that only asks whether a result such as `satisfied` has appeared fits polling.